**Keeping Claude Code telemetry flowing when adopting the Claude apps gateway**

An organization that collects Claude Code telemetry directly has two ways to keep its collector fed after developers begin signing in to a Claude apps gateway with `/login`. To bypass the gateway's relay, name the collector in a policy so that the CLI exports to it. To have the gateway receive the OTLP/HTTP exports and pass them on, list the collector as a `forward_to` destination.